**Mocked or real MCP servers in a plugin eval**

A Claude Code plugin that includes MCP servers can be tested three ways with `claude plugin eval` (v2.1.269 or later). Answering tool calls from mocks, with agent-mock answers saved for replay, is the default and corresponds to `--mocks record`. Keeping the mocks while starting real servers wherever no mock exists takes `--allow-real-servers` on top of that mode. Ignoring the mocks and starting all of the real servers takes `--mocks off`. Real servers' tools also need an `--allow-tools` grant in the form `mcp__plugin_<plugin>_<server>__<tool>`.